# The corporate-legal Plugin Across the Phases of a Deal

Anthropic's Claude for Legal includes a corporate-legal plugin whose commands, skills and scheduled agent line up with the phases of a transaction. All of its work product is a draft that an attorney must review.

**Kickoff**
`/corporate-legal:cold-start-interview` performs the house cold-start. It accepts an optional `--new-deal` flag for kicking off a deal.

**Diligence**
Deal documents sit in a virtual data room (VDR). The scheduled dataroom-watcher agent monitors uploads to the VDR and posts checklist status. `/corporate-legal:tabular-review` lays documents out one per row and cites every cell. `/corporate-legal:diligence-issue-extraction` pulls issues from VDR documents according to house thresholds. Two skills without slash commands also belong here: ai-tool-handoff detects Luminance or Kira and QAs bulk-tool output, and deal-team-summary aggregates diligence findings into a deal briefing.

**Disclosure and approvals**
The material contracts disclosure schedule is built by `/corporate-legal:material-contract-schedule`. A board or committee consent is drafted in house format by `/corporate-legal:written-consent`. Minutes for a board or committee, also in house format, come from board-minutes, the third skill that lacks a slash command.

**Closing**
To see what is blocking close, along with the critical path, run `/corporate-legal:closing-checklist`.

**After closing**
`/corporate-legal:integration-management` is the post-closing integration tracker, and it includes consent tracking. `/corporate-legal:entity-compliance` is the tracker for entity compliance across jurisdictions.